Claiming work and serving a single session are separate jobs in self-hosted Claude Managed Agents (beta), and the `ant` CLI has a worker command suited to each. If the process should take work items from the environment's queue, start `ant beta:worker poll`. If the process should deal with exactly one claimed session and then terminate, as the entrypoint of a per-session sandbox does, start `ant beta:worker run`.